# Design note: one Claude dependency for several services

**Context.** Our team maintains a Bun service, a Nitro server, some Deno scripts, one Cloudflare Worker and one function on the Vercel Edge Runtime. All five need to call the Claude API, and we want a single client library for them.

**Decision.** We will adopt the Anthropic SDK for TypeScript. Its npm package name is `@anthropic-ai/sdk`, and it is added to a project with this command:

```sh
npm install @anthropic-ai/sdk
```

**Runtime coverage.** Every one of our environments is on the SDK's supported list. Cloudflare Workers and the Vercel Edge Runtime are supported with no version number attached. The other three carry minimums, which become our floors:

- The Bun service must run Bun 1.0 or later.
- The Nitro server must run Nitro v2.6 or greater.
- The Deno scripts must run on Deno v1.28.0 or higher.

**Compiler.** The SDK supports TypeScript 5.0 and above, so any package that still builds with an older compiler gets upgraded before it takes the dependency.

**License.** The project is licensed under the Apache License, Version 2.0. It previously used the MIT License, and that license continues to apply in two cases: versions released before the change, and third-party contributions merged before the change. Our dependency list will record Apache 2.0 and note both MIT exceptions.